**Reaching another mod's controls and panes in Claude Code**

A Claude Code mod can handle events for interface parts that belong to a different mod: its controls, its panes, and its row above the prompt. To do so, the hook names its target in the filter object, called a matcher, that `on` accepts. For one mod, give that mod's name and leave off the marketplace. For all mods, give `'*'`, which works only from Claude Code v2.1.323 onward. Either value goes in the `plugin` field.

```javascript
on('ui.select', { plugin: 'other-mod' }, async ($, e, next) => {
  return next(e)
})
```